**Beyond "run N agents at once," which workflow designs does Anthropic's orchestration mode example offer the model?**

The example, built on the Claude API, lists three quality patterns in the description of its `Workflow` tool, which runs subtasks as parallel agents:

- **Adversarial verification:** a second wave of agents checks the findings of the first wave against the source material.
- **Completeness critic:** a single agent hunts for whatever the other agents missed.
- **Multiphase sequencing:** understand, design, implement and review each become a separate workflow call, and results are read between phases.

All three are written as prose in the tool description. They are not arguments, because the tool's only input property is `subtasks`, an array of prompt strings. Fan-out multiplies token usage, so the mode suits work that justifies the cost.